`client.Beta.Sessions.Threads.Get` is the Go SDK method for GetThread in Claude Managed Agents (beta). It retrieves one thread, a subagent's event stream in a multiagent session, through `GET /v1/sessions/{session_id}/threads/{thread_id}`. The returned thread carries `status`, `parent_thread_id`, `stats` and `usage`. It also carries `agent`, which holds a snapshot of the agent.